**Waiting before listeners and control calls in Zoom Virtual Agent (web)**

Before a web page registers event listeners or makes control calls for Zoom Virtual Agent, it waits for readiness, and it does so after injecting the script with its API key and env. The Zoom plugin's virtual-agent skill, in the anthropics/knowledge-work-plugins GitHub repository, names two ways to perform that wait. One is waiting for `zoomCampaignSdk:ready`; the other is the method `waitForReady()`.